**How do I stop `PROPFIND` requests with a Claude Tag block entry?**

*Do I just add it to the methods array?*

Set `methods` to `null` instead. In the Claude Tag API (beta, Claude Enterprise organizations only), a domain entry's `methods` field takes seven values: `GET`, `HEAD`, `POST`, `PUT`, `PATCH`, `DELETE` and `OPTIONS`. `PROPFIND` isn't one of them.

Spelling out all seven won't catch it either, because a block entry blocks only the methods it lists. The `null` value is what blocks every method:

```json
{
  "match": {"hosts": ["example.com"], "methods": null},
  "action": {"type": "block"}
}
```

This entry covers the seven named methods as well as `PROPFIND`. The field is `Methods` in C# and Go and `http_methods` in Ruby.